# Keeping account automation away from an EFS bucket

Many AWS accounts run jobs that adjust buckets, name roles or raise alarms. A bucket deployed for Enterprise Frontier Safeguards (EFS) from its CloudFormation template needs these jobs scoped with care.

**Cleanup and remediation jobs.** Exclude the stack's resources. After deployment, the bucket configuration, bucket policy, key policy, roles and role policies must not be edited, with one exception: setting `ReviewExpiryDays`, the lifetime of review files. A job that removes a required lifecycle rule or adds an expiry rule makes the bucket fail "Test setup" or a later check.

**Pipelines that update the stack.** Rerun the deploy command with its `--parameter-overrides` part. Any parameter left out keeps its old value, even when the template file holds a different one.

**Role naming conventions.** A convention that produces a name like `anthropic-efs-deployer` locks that role out. The bucket policy denies IAM roles named `anthropic-efs-*`, apart from roles in the same account that have no path and start with `anthropic-efs-<RoleDigest value>-`. Your own roles, the deploying role included, should avoid the string in both name and path.

**Alerts on denied calls and new objects.** "Test setup" and later checks try the roles, and some tries are supposed to be refused. They also create and delete a small object under `verify/` or `safeguards-data/verify/`, or under `transcripts/test-setup/` for transcripts. Expected locations otherwise include `transcripts/`, `review-cases/`, `review-responses/`, `review-summaries/` and `review-notices/`, and the rules for retained data apply both at the top level and under `safeguards-data/`.

**Delete auditing.** With CloudTrail data events turned on for the bucket, each delete by a role is logged with the role and its source identity. Lifecycle expiry never appears there. Review automation roles too: anyone able to create IAM roles, or holding wide S3 and KMS rights, can read transcripts, review files and file metadata, delete files and cut off Anthropic's access.